**Q: I turned on `strict: true` for my tools, yet Claude's final answer to the user is still free-form prose. Wasn't strict mode supposed to give me JSON?**

Strict mode covers a different part of the exchange. Structured outputs in the Claude API are two features:

- **Strict tool use** (`strict: true`) holds tool *inputs* to their schemas. It governs the arguments that Claude passes when it calls your tool.
- **JSON outputs** (`output_config.format`) control the format of Claude's *response*.

You've enabled the first and are expecting the effect of the second. To get the final answer as schema-shaped JSON, put your response schema in `output_config.format`. Keep `strict: true` on the tools if you also want their arguments held to each tool's `input_schema`.